**I assumed everything in Claude Code's cached server-managed settings kicks in instantly at launch, including our Bedrock switch and API key. Is that right?**

Not for those variables. Server-managed settings come from the claude.ai console on Team and Enterprise plans, and Claude Code keeps several kinds of cached `env` values inactive until the server confirms the payload for the session. Among them:

- API routing and provider selection, including `ANTHROPIC_BASE_URL`, `CLAUDE_CODE_USE_BEDROCK`, `CLAUDE_CODE_USE_VERTEX`, and endpoint URLs such as `ANTHROPIC_BEDROCK_BASE_URL`
- Credentials such as `ANTHROPIC_API_KEY`, `ANTHROPIC_AUTH_TOKEN`, and `CLAUDE_CODE_OAUTH_TOKEN`
- `CLAUDE_CONFIG_DIR`, which selects the configuration directory

This prevents a cached endpoint or credential from redirecting or re-authenticating the settings fetch. Only the server-fetched cache is treated this way; values deployed to the device through MDM or `managed-settings.json` are unaffected.